While planning a research agent for a consulting firm, an engineer lists what Claude should do: run shell commands, edit files, keep notes between sessions, run code, read the web and click through a dashboard. To estimate the work, he needs to know which of these his team must execute itself.

The Anthropic-provided tools on the Claude API split by where they run. Client-side tools are executed by the developer's application code, and server-side tools run on Anthropic infrastructure.

| Tool | Side |
| --- | --- |
| Bash | Client |
| Text editor | Client |
| Memory | Client |
| Code execution | Server |
| Web search and web fetch | Server |
| Computer use | Client or server |

His team therefore executes bash, text editor and memory calls. Code execution and the web tools only need declaring in `tools`. For computer use, the team chooses between self-hosting and Anthropic hosting.